**Q: There's a report in one of my connected apps that I'd love to go through with Claude in a chat. How do I pull it in, and where does it end up?**

Ask Claude for it in plain language, for example, "Get the Q3 report from my Finance folder." This uses file transfers with connectors, a beta feature that works with apps from the connectors directory whose developers have added file support. Saving follows the permission you set for that connector tool.

In a chat, the file is saved to that chat. Claude can open it there, and you can open or download it from the chat yourself. On Team and Enterprise plans, saving is off until an owner turns it on.